It is month end, and an accountant suspects that some bills which normally arrive every month have not reached wflow.com yet. The electricity invoice is one she can't find, and she needs to book accruals for whatever is absent.

The Wflow plugin for Claude includes `missing-recurring-invoices`, a skill intended for accountants. It looks for regular received invoices, such as rent, energy, licences and services, that are missing in wflow.com for a month. It then prepares an Excel basis for accruals, with details including the amount, cost centre, contract and activity. The accountant picks the month she is closing and works from that Excel file. The Wflow plugin requires the wflow MCP server.